The four-step method that Anthropic recommends for measuring a Claude workload runs in order. Collect a few tasks from production logs, weighted like real traffic, and give each an outcome check and a recorded cost. Baseline the model tiers across effort levels and plot score against spend. Only when a gap remains that effort can't close, add the multimodel strategy that fits and re-run the suite. Finally, shadow the winning configuration on a slice of traffic before cutover, and keep the suite running afterward.